Keeping a fleet of automated browsers alive has become the main chore for the maintainer of a recipe chatbot, yet all the bot does is read a link that a user pastes or look for a few cooking articles on a topic. It never clicks or types on a site.

Claude Platform has lighter options than the browser use tool for this. The web fetch tool and the web search tool cover reading pages that Claude can be pointed to and finding sources on the web. Both are server tools, meaning the API runs them, so there is no browser to operate.

The browser use tool (`browser_toolset_20260801`) is a client toolset whose calls the application must run in its own browser. It is the right pick when a task means acting on webpages, or when pages build their content with JavaScript. Reading ordinary recipe links and searching for articles need neither.